Whether an organization can use fast mode with Claude Opus 5.5, Claude Mythos 5.2, or Claude Fable 5.2 depends on its Claude Platform usage tier. From the Evaluation tier, it first has to move up to Start, Build, or Scale. In any of those three tiers there is no access request to file, because these models come with a default fast mode rate limit.